**How do you reach Claude features that aren't in the standard API yet?**

*I keep hearing about people using capabilities that are still marked experimental. Is there a mechanism for this on Claude Platform, and what's it called?*

The mechanism is the beta header. On Claude Platform, beta headers let you access experimental features and new model capabilities before they become part of the standard API.

Claude Managed Agents is a concrete case. Its agent configurations, which package a model, system prompt, tools, MCP servers and skills into a reusable, versioned resource, are in beta on every model. Their required beta header is `managed-agents-2026-04-01`. When a feature lists a required beta header like this one, that value is how you get access while the feature remains in beta.